An ordinary call, one with a single final result, is the form that lets `tool_reference` blocks reach Claude in the Claude Messages API. If an async call's progress update or call-ending late result holds blocks that Claude might need, convert that call alone instead of deleting them: end it, replace its first result with one final result containing only the blocks, and remove its late results from `messages`. Other calls can stay async, and the wait tool remains in `tools`. The edits invalidate the prompt cache from the first edited message on.